**I put one entry in `networkPolicy.egress.mcpServers` for a new server. Why would that affect the MCP servers in the same namespace as our Claude Enterprise tunnel?**

That first entry changed the rule for all of them. With the Helm chart's egress policy on, a default rule allows all pods in the release's namespace, and the first entry in `networkPolicy.egress.mcpServers` ends that default. Servers that relied on it are no longer covered.

Adding the new server was correct, since the list needs it when the egress policy is on. Because the list was empty, your other servers have to be added too. Note that this is a top-level chart value; it doesn't go under `gateway.config` with the routes and proxy settings.